**`~/.claude.json` and unattended runs (Claude Code 2.1.318)**

`~/.claude.json` is no longer rewritten on every unattended run of Claude Code when nothing in it has changed. Anthropic made this improvement in version 2.1.318 of its agentic coding tool. The changelog counts two kinds of run as unattended: invocations of `claude -p`, and apps built on the SDK.